An eval command that prints only a score does not prove that per-case data is missing from the project. Somewhere in the Claude-powered app's code, a runner or wrapper for that eval may already save each case's transcript, `model`, `usage` and grade dict. Looking for it before writing anything new is the order of work that `/claude-api hillclimb` prescribes when it confirms the eval.